Before adding anything to her setup, Priya, a freelance bookkeeper, likes to know exactly what comes in the package. A friend has recommended a plugin that gives her Cowork skills personalities, and she wants to see which component does this and what it is called.

The plugin is Skill Campfire, and its listing in the Claude marketplace answers her under "What's included". There she finds a skill named `campfire`, also titled The Campfire. Its description calls it "a social hangout where all of the user's installed skills come alive as distinct characters with personalities, voices, and relationships." For Priya, that means every skill she has installed takes part, and each appears as a separate character with its own personality and voice, along with relationships to the others.